**Can my retry wrapper include 400s?**

*I have one generic wrapper around all Claude Compliance API calls that repeats anything non-2xx three times.*

Take 400 out of it. A 400 Bad Request from the Compliance API means that the request was syntactically valid but the server rejected a parameter or a header, or that the Compliance API is not enabled for the organization. Read the message, correct the cause that it names (or enable the API), and then resend.

Two values of `error.details.error_code` need their own handling. With `transcript_page_read_limit_exceeded`, a page of a session's transcript is too large to read even though the parameters can all be valid, and the same request should not be sent again. With `api_key_not_restricted_to_organization`, the fix is a new key.